Kwame, a finance lead at a venture fund, already has an account in his firm's bill and approval system. A friend at another fund asks Claude about her books, and he wants to know how his own team gets the same ability.

The system is Ceviche, a finance operations platform for venture funds and fund administrators. The feature his friend uses is Ceviche MCP, which gives Claude read-only access to a team's books in Ceviche. Ceviche MCP is turned on per team, so the fact that it works at her fund says nothing about whether it is on for his.

To have it turned on, a team contacts Ceviche at operations@ceviche.ai. Kwame's step is to write to that address and ask for Ceviche MCP for his team. To use it, he signs in with his Ceviche account.